# How to move the API key back to `X-Api-Key` with a request hook (Python, PHP, Ruby)

Anthropic's SDKs for Claude API version `2026-10-21` send the API key as `Authorization: Bearer <key>`. If a proxy must still receive `X-Api-Key`, the Python, PHP and Ruby SDKs let you rewrite each outgoing request.

**Python 2.0.0.** Give the HTTP client an `auth` function. It runs for every request, retries included.

```python
import httpx2
from anthropic import Anthropic, DefaultHttpxClient


def send_x_api_key(request: httpx2.Request) -> httpx2.Request:
    if request.headers.get("Authorization") == f"Bearer {api_key}":
        del request.headers["Authorization"]
        request.headers["X-Api-Key"] = api_key
    return request


client = Anthropic(api_key=api_key, http_client=DefaultHttpxClient(auth=send_x_api_key))
```

For `AsyncAnthropic`, reuse the function with `http_client=DefaultAsyncHttpxClient(auth=send_x_api_key)`.

**PHP.** Register a middleware through `requestOptions`.

```php
use Anthropic\Client;
use Psr\Http\Message\RequestInterface;
use Psr\Http\Message\ResponseInterface;

$sendXApiKey = fn (RequestInterface $request, callable $next): ResponseInterface => $next(
    $request->withoutHeader('Authorization')->withHeader('X-Api-Key', $apiKey)
);

$client = new Client(apiKey: $apiKey, requestOptions: ['middleware' => [$sendXApiKey]]);
```

Avoid the client's `extraHeaders` here. A request with `extraHeaders` of its own replaces the client's set, and each `$client->beta` endpoint that needs a beta header is such a request.

**Ruby.** Pass a lambda as `middleware:`.

```ruby
send_x_api_key = lambda do |req, nxt|
  next nxt.call(req) unless req.headers["authorization"] == "Bearer #{api_key}"
  nxt.call(req.with(headers: {**req.headers.except("authorization"), "x-api-key" => api_key}))
end

client = Anthropic::Client.new(api_key: api_key, middleware: send_x_api_key)
```

The `unless` check skips requests that aren't carrying the key, for example after a redirect to a different origin.

In all three languages the client still receives the key through its normal option. The hook deletes `Authorization`, writes `X-Api-Key`, and hands the request on.